**A colleague told me ThoughtSpot Spottercode is just a connector with nothing else bundled in. Is that so?**

No, the ThoughtSpot Spottercode plugin comes with more than its connector. Alongside the Spottercode connector, which connects to spottercode.thoughtspot.app, the Claude marketplace listing names three further items, each described as guidance. The first is `get-developer-docs-reference`, for searching general ThoughtSpot developer documentation. The second, `get-rest-api-reference`, covers working with the ThoughtSpot REST API v2. The third is `get-visual-embed-sdk-reference`, which deals with embedding ThoughtSpot content in web applications using the Visual Embed SDK. That makes four listed components in all.